**We've tuned retrieval for ages on our Claude RAG pipeline. Does the model's context window actually matter, or is it all about the retriever?**

It matters. In retrieval augmented generation (RAG), Claude answers using content pulled from your own knowledge base or documents, and the size of the context window determines how much of that retrieved information the model can use. A larger context window enables better use of the retrieved content, which in turn affects the quality and effectiveness of the generated responses. This relationship was stated in the recorded evaluation of the Claude Cookbook RAG guide, published July 2, 2024, where the reference answer and the generated answer agreed on it.